# Questions and Answers on Lead Follow-Up for GoHighLevel

**What is Lead Follow-Up for GoHighLevel?**
It is a MakeBox plugin listed in the Claude marketplace. It lets a user see which GoHighLevel leads, or prospective customers, are still waiting for an answer, and it prepares a ready message for each of them.

**What form do the drafts take?**
Each draft is an SMS or an email.

**Does it send messages without asking?**
No. The plugin sends only what the user approves.

**What does it do besides drafting replies?**
It has three further follow-up functions. It finds leads that went quiet, it sets follow-up reminders, and it shows who replied.

**Is it limited to lead follow-up?**
According to its listing, it is not. The listing says, "You get all MakeBox tools for GoHighLevel, not only lead follow-up," and counts more than 700 actions. Those actions are for contacts, conversations, calendars, deals, workflows, invoices, emails, social posts and more.

**Does each MakeBox plugin for GoHighLevel need its own plan?**
The listing says a single plan is enough: "One MakeBox plan covers all the tools and all MakeBox plugins for GoHighLevel." By that claim, the plan used for Lead Follow-Up for GoHighLevel also covers the full set of MakeBox tools and the other MakeBox plugins made for GoHighLevel.